Suppose a Claude Messages API stream fails after a text passage has arrived and while a tool call is only half delivered. The incomplete tool call can't be partially recovered, and the same limit holds for incomplete thinking. The place to resume from is the latest text that the message contained. Recovery code should therefore check each content block's type: `tool_use` and `thinking` blocks have no partial recovery, while the most recent `text` block is the resume point. A stream using strict tools or structured outputs isn't continued at all and is requested again.